**First week on call: which queue number maps to which alert?**

*I inherited monitoring for self-hosted Claude Managed Agents and the stats response has four values I don't recognize.*

The beta endpoint `GET /v1/environments/{environment_id}/work/stats` returns a `work_queue_stats` object, and each field answers a different operational question:

- **Are we falling behind?** `depth` counts items waiting to be claimed. Use it for backlog alerts and for scaling the worker fleet.
- **Is a worker stuck?** `pending` counts items claimed but not yet acknowledged. A sustained non-zero value points to a stalled worker.
- **How long is the worst wait?** `oldest_queued_at` is the timestamp of the oldest item still in the queue.
- **Is anyone listening?** `workers_polling` counts workers that polled in the last 30 seconds, which makes it the liveness alert.